**Q: Comparing Claude Fable, Opus and Sonnet for a cache-heavy workload. Can I apply one discount for cached tokens across the board?**

No. A cache read, meaning tokens served from an existing prompt cache entry, is priced per model on the Claude API:

| Models | Read price vs. base input | Per million tokens |
|---|---|---|
| Claude Fable 5.2, Claude Mythos 5.2 | 0.025× | $0.20 |
| Claude Fable 5.1, Claude Mythos 5.1 | 0.025× | $0.25 |
| Claude Opus 5.6, Claude Opus 5.5 | 0.05× | $0.20 |
| Claude Sonnet 5.6, Claude Sonnet 5.5 | 0.05× | $0.10 |
| Other models | about 0.1× | depends on base price |

The multiplier and the dollar figure are separate things: Claude Fable 5.2 and Claude Opus 5.6 both charge $0.20/MTok for reads despite different ratios.